"Roles that trust this sub value are open to other channels too" is a warning on a channel's page in the Claude Tag console. It marks a subject, the `sub` claim naming the agent in a Federated agent access identity token, that belongs to an agent several Slack channels share. Any rule pinned to that subject accepts tokens from those other channels as well. The warning lives only in the console, so a subject copied out of a token or a log can be shared in the same way with no message saying so.